**Q: How do new versions of the Claude Agent SDK for Python get released?**

There are two release paths for the `claude-agent-sdk` package, which lives in the anthropics/claude-agent-sdk-python repository. The automatic path is triggered by a bump to the version of the Claude Code CLI that is bundled with the SDK. The manual path is started by a person through the GitHub Actions UI. Only the trigger and the steps before publishing differ, because both flows end by calling one shared, reusable workflow named `build-and-publish.yml`. Whether a release began with a CLI version bump or with a click in GitHub Actions, that same workflow builds and publishes it.